Kwame writes onboarding guides for new engineers at a logistics company. He was drafting a page on Ruby support in Claude Code and found the plugin's own instructions brief, covering supported file extensions, installation and the required Ruby version. He wanted somewhere to send readers whose questions went further.

The README of the ruby-lsp plugin, a Ruby language server for Claude Code in Anthropic's claude-plugins-official repository, ends with a "More Information" list of two links. One is the Ruby LSP Website, at https://shopify.github.io/ruby-lsp/. The other is the GitHub repository Shopify/ruby-lsp, at https://github.com/Shopify/ruby-lsp. Both addresses are under the Shopify name, separate from Anthropic's repository. Kwame can put the basics in his guide, such as `gem install ruby-lsp` and the need for Ruby 3.0 or later, and list those two addresses for everything beyond that.